Priya, a finance analyst writing her first Snowflake queries, has three small questions: how to name a table fully, how to refer to a column with mixed capitals, and how to select everything except one column. The Snowflake dialect notes in the example skill from `data-context-extractor`, part of the `data` plugin in Anthropic's repository anthropics/knowledge-work-plugins, cover all three.

Tables are referenced as database, schema and table joined by dots. For the example's fictional company ShopCo the pattern is `SHOPCO_DW.SCHEMA.TABLE`, as in `SHOPCO_DW.CORE.FCT_ORDERS`. Case-sensitive names go in double quotes, as in `"Column_Name"`. Column exclusion uses this form:

```sql
SELECT * EXCLUDE (column_to_exclude)
```

Priya puts the name of the unwanted column inside the parentheses.